For Zoom to take on a customer's IAM role when uploading Video SDK recordings, the role must trust Zoom's ARN, and only when the external ID matches the customer's Zoom account ID. The condition that enforces the match is:

```json
"Condition": {
  "StringEquals": {
    "sts:ExternalId": "YOUR_ZOOM_ACCOUNT_ID"
  }
}
```

It sits in a statement that allows `sts:AssumeRole` with `"AWS": "Zoom_ARN"` as principal. The Zoom plugin for Claude presents this statement as the trust relationship for Cross Account Access in BYOS (Bring Your Own Storage).